# Questions an implementer might ask about the Migration Kit's gap inventory

In the Claude Code Migration Kit, implementers translate files, guided by a rulebook and by the gap inventory built with `prompts/02-gap-inventory.md`.

**How is the inventory meant to be used?**
By grep, before a file is translated. It is a single flat table rather than a document for reading in order. Each site has one row holding the file, symbol, source construct, classification, answer (the target translation), evidence and status.

**What happens at a row marked UNKNOWN?**
The implementer ports it mechanically. An UNKNOWN row is one left unresolved, but it carries a deterministic translation anyway: the most conservative representation available in the target language, together with a greppable TODO marker. The batch keeps moving and the open question can be found later by search.

**Parallel agents built the table, so how did it become one file?**
The classifiers never shared a file. Each wrote its own shard, named `migration/inventory.<category>.tsv`, and the orchestrator merged them at the end. The merge removes duplicates on (file, symbol, source_construct) keys, so retrying after a partial write costs nothing, and it sorts deterministically.

**Could a row contradict the rulebook?**
A joint audit hunts for that once every site has a row. Adversarial agents read both artifacts together, looking for a row the rules would translate wrong or a rule that no row exercises. The prompt allows "no contradiction without an example", so each conflict names the rule, the row and the concrete translation that goes wrong. Confirmed fixes are applied on the inventory side, whereas rulebook changes are queued for the human and not applied by Claude.